**What Escape does in Claude Code's vim mode**

*I switched on vim mode in Claude Code and pressed Escape expecting a cancel. It didn't happen. Bug?*

That is the intended behavior. With vim mode enabled through the Editor mode setting in `/config`, the Escape key moves the input from INSERT mode to NORMAL mode, and the `chat:cancel` action is not triggered.

Vim mode and keybindings run independently in Claude Code. Vim mode deals with text-level input such as modes, motions and cursor movement, while the keybinding system handles component-level actions like submitting a message. Leaving INSERT mode is a mode change, which is vim mode's job. Most Ctrl+key shortcuts, by contrast, pass through to the keybinding system.